# Decision guide: configuring scripted Claude Code runs and Agent SDK sessions

Two choices in automated use of Claude Code have side effects that are easy to overlook: how you supply instructions, and where you pass the allowlist for HTTP hooks.

## Do you want the git status snapshot?

The snapshot is the branch, status and recent-commit information read when a conversation starts. Leaving `includeGitInstructions` at `true` is not enough to keep it, because a replaced system prompt drops it.

| Surface | Starts without the snapshot | Keeps it (outside bare mode) |
| :- | :- | :- |
| Non-interactive `-p` run | `--system-prompt`, `--system-prompt-file`, or a custom agent with its own prompt from `--agent` or the `agent` setting | No custom agent, with instructions added by `--append-system-prompt` |
| Agent SDK | A custom system prompt, a custom main-thread agent, or no system prompt (the minimal default) | The `claude_code` preset with no custom `agent` |

If the run should begin with that repository information, pick from the right-hand column.

## Where should the hook allowlist go?

`allowedHttpHookUrls` restricts the URLs that HTTP hooks can target.

- **For hooks your organization deploys**, set it in managed settings.
- **For other hooks**, any settings file works.
- **From the Agent SDK**, pass it in the `settings` option. A list with entries placed in the `managedSettings` option is ignored by Claude Code.

Lists from several settings files combine into one. A covered hook runs only if its URL fits a pattern in the combined list.